After the weekend, a research scientist picks up Friday's Claude Code session, in which Claude had edited her analysis scripts. She wants to know whether the pane of changes will come back by itself.

With Claude Code's `diff` mod, a resumed or continued session whose transcript already holds a qualifying edit, a successful edit by the main loop, opens the pane as soon as the terminal width is known. The usual terms for opening unasked apply, including the fullscreen layout, enough columns, file checkpointing, and a fetch that lists a file.

If she committed everything on Friday, the tree lists nothing. The built-in panel opens on the history it restores even then. The mod does not; it leaves that case to the next edit or shell command that lands.